The structural review in `audit-xls`, a skill of the earnings-reviewer plugin in Anthropic's anthropics/financial-services repository, runs only at model scope, the whole-workbook audit. It asks whether inputs are clearly separated from calculations and whether a color convention is applied consistently: blue=input, black=formula, green=link, or whatever the model uses. It checks that tabs follow a logical order (Assumptions → IS → BS → CF → Valuation, covering income statement, balance sheet and cash flow) and that date headers and units (thousands vs millions vs actuals) are consistent.